Hikers send wide summit panoramas to a trail app, and its developer wonders whether Claude will refuse them or bill for every pixel. By default neither happens. Each Claude model has a long-edge limit and a visual-token limit: 2,576 px and 4,784 tokens on Claude 4.7 and later models, and 1,568 px and 1,568 tokens on all others. A visual token is a 28×28-pixel patch. An image over either limit is scaled to the largest size that fits, with its aspect ratio preserved, and this caps the token cost. The separate 8000x8000 px maximum still applies.

Two exceptions exist. Setting the image block's `transformations` field makes the API reject an oversized image with an error instead of shrinking it. Screenshots and zoom images returned to the computer use and browser use toolsets are always rejected when oversized, so the application must resize them.